**Q: Same long request, two Claude models: the newer one answers, the pre-4.5 one refuses. Can I make them match?**

Yes, with a beta header. The difference appears when input tokens plus `max_tokens` come to more than the context window. Claude 4.5 models and newer accept such a request, while earlier models return a validation error. Send this beta header on calls to the earlier model:

```
model-context-window-exceeded-2025-08-26
```

It opts that model in to the newer behavior: the Claude API takes the request, and if generation hits the window limit, the response ends with `stop_reason: "model_context_window_exceeded"`. One case stays the same. When the input alone is larger than the context window, every model returns a 400 `invalid_request_error` saying "prompt is too long".